A virtual assistant manages online shops for three craft sellers: one sells candles, one sells sewing patterns as files, and one uses print on demand. He wants a full inventory of what a single Claude add-on can do before recommending it to all three.

The Create Listing for Etsy plugin, listed in the Claude marketplace, includes seven skills, each built for one listing task:

- `add-options-and-sizes` sets up variations with price and stock.
- `add-personalization` sets up fields for custom items.
- `copy-a-listing` makes a new listing from an existing one.
- `digital-listing` creates a listing for a download.
- `listing-from-photo` builds a complete listing from a photo or a few facts.
- `missing-facts-check` finds what a draft still needs.
- `printify-listing` writes text for a Printify product.

The candle maker would likely start with `listing-from-photo`, the pattern seller with `digital-listing`, and the print-on-demand seller, if she works with Printify or print on demand generally, with `printify-listing`.